**Before I add Etherscan to Claude: am I right that I don't have to sign up at Etherscan or paste in an API key first?**

Yes, that matches what the listing says. The Claude marketplace listing for the Etherscan connector states: "No API key or account is required." The connector gives Claude read-only access to public onchain data through the Etherscan API V2, and according to the listing you do not need to create an account or supply an API key (a credential string that identifies you to a service) to use it. You add it to Claude and can then ask about wallets, transactions or contracts on the 60+ EVM chains it covers.